**Two chores before moving off the Claude API**

A move from `anthropic` to `bedrock`, `vertex`, `foundry`, or `gateway` in self-hosted Claude Managed Agents can leave agents displaying a region that is silently disregarded. They keep working, so verify ahead of time that the destination provider runs in the region those agents pinned through `inference_geo`. The second chore is a configuration cleanup. If you configured whether a substitute model may answer declined requests, delete that setting first, because only `anthropic` takes it. Its name is `inference.model_fallback`.